# Help desk reference: notices introduced by Claude Desktop v5.1231.0

Claude Desktop v5.1231.0 (2026-11-10) brought several notices that users may report. Each entry gives the cause and the response.

**"Claude could not start"**
Platform: Windows.
Cause: another program kept using a file that Claude needed, and the app stopped at launch. The same stop was silent when Windows started Claude at sign-in, so a report that Claude never appeared after sign-in can share this cause.
Response: have the user close other programs or restart the computer, then reopen Claude.

**A request to sign in after an SSH session dropped**
Platform: Code sessions on Mac and Linux that reach the host through several jump hosts.
Cause: a jump host had asked for a password or code in this version. After that, a dropped session retried only rarely, where earlier it had redialed the jump host over and over.
Response: the user signs in.

**A card refusing a worktree session**
Platform: Code sessions on SSH and WSL hosts.
Cause: Git can't use the folder's `.git`. Such folders were now refused in most cases, whereas before the session started without a worktree.
Response: read the reason on the card.

**A running task or session says it left Auto mode**
Platform: third-party deployments, in Cowork tasks and in Code sessions other than WSL sessions.
Cause: an administrator set `autoModeEnabled` to `false` through device management. The value applied without a restart at the next configuration check, which happens every 10 minutes by default.
Response: explain that the organization turned Auto mode off.